**Q: Before migrating from Claude Haiku 4.5 to 5.5, what should I search my request-building code for?**

Look for these patterns, each of which can return a 400 error on Claude Haiku 5.5 (launched October 7, 2026):

- `budget_tokens`, which is manual extended thinking
- the sampling parameters `temperature`, `top_p`, and `top_k`
- assistant message prefill, where your request supplies the start of the model's reply

One more case won't show up in a keyword search. A request that sends thinking blocks back after `system`, `tools`, or earlier turns have changed can also return a 400 error on Claude Haiku 5.5. Review any code that edits the system prompt, swaps tools, or rewrites history mid-conversation. Computer use code needs a check too, since `computer_20250124` returns a 400 error on this model.